**Q: Whimsical plugin for Claude: which diagram types can it make?**

Six kinds of output are named in the Whimsical plugin's Claude marketplace listing: flowcharts, sequence diagrams, architecture diagrams, mind maps, wireframes and interactive UI designs. Four of these also appear by name in the plugin's tool list, which includes edit_flowchart, edit_sequence_diagram, edit_mindmap and edit_wireframe. Architecture diagrams and interactive UI designs are listed as things the plugin can create, although no tool carries either name. Besides diagrams, the Whimsical plugin works with docs.